**Q: My MCP server sometimes gets a cancellation for a request it already answered. Is the client broken?**

Not necessarily, since the protocol allows for this. In the Model Context Protocol (MCP), version 2026-07-28, a client sends `notifications/cancelled` to cancel a request it issued earlier, and that request SHOULD still be in flight. Communication latency means the notification MAY nevertheless arrive after the request has already finished. Your server can complete the work while the cancellation is still on its way.

So a server can't assume that the `requestId` in a cancellation always points to running work. When the request is still being processed, the notification means the result will be unused and the associated processing SHOULD cease.